Searching the claude.ai menus for a "posture" heading got a developer at a bike-share app nowhere. A colleague had sent her a screenshot of a security review screen, but the title in the screenshot didn't match the name everyone used in chat, and she wondered whether there were two separate tools.

There is one page with two labels. The menu item is called **Security posture**, and it sits under **Organization settings** in claude.ai. Clicking it opens a page whose heading reads **Security Center**. The direct address is `https://claude.ai/admin-settings/security-center`.

If she still can't get in, the cause may be access. A member sees the Security posture page only when one of that member's roles grants access, and a role grants access only if Security posture is available to the organization.